After a busy open house, Tomasz has a sheet of visitor names, one past client with a new phone number, and a duplicate record he wants gone.

The BoldTrail plugin for Claude handles most of that list in plain language. It can add new contacts, so the visitors go into his BoldTrail account. It can update contact details, which covers the changed phone number, and it can add notes about what each visitor said. To check whether someone is already in the database, Tomasz can have Claude find contacts by name, status, tag or owning agent, and then open a contact's full profile and timeline.

The duplicate is the exception. Deleting contacts is not available through the BoldTrail plugin, so Claude cannot remove that record for him.